# Decision guide: which `BetaUsage` field answers the question

Responses in the Claude beta Messages API report usage through the `BetaUsage` object. The right field depends on what needs to be known.

**To find the output that is billed,** read `output_tokens`. It is the inclusive and authoritative total for billing.

**To see what that output was spent on,** read `output_tokens_details`, a `BetaOutputTokensDetails` object or null. It is a read-only decomposition by category, meant for observability. One use is seeing how many billed output tokens went to internal reasoning that may have been summarized before it was returned. Since `output_tokens` is already inclusive, the breakdown is a view inside that total.

**To check caching,** choose among three fields. `cache_read_input_tokens` counts input tokens read from the cache. `cache_creation_input_tokens` counts input tokens used to create the cache entry. `cache_creation`, a `BetaCacheCreation` object or null, gives cached tokens broken down by TTL (time to live).

**To learn which tier handled the request,** read `service_tier`, whose values are `"standard"`, `"priority"`, `"batch"` or null.

**To learn the inference speed mode,** read `speed`, whose values are `"standard"`, `"fast"` or null.

**To learn the outcome of a `fallback_credit_token`,** read `fallback_credit`, a `BetaFallbackCreditUsage` object or null. Expect it whenever a non-batch request carried the token, in either redemption mode. Do not expect it otherwise. In particular, a batch item accepts the token and then ignores it, so no outcome object comes back.